**Q: New to Claude Code Desktop. How do I set up a task that runs on my own computer on a schedule?**

Create a local scheduled task (Claude Desktop 1.1.5368 or later):

1. In the **Code** tab, click **Scheduled** in the sidebar or its **More** menu.
2. Click **New task** or **New**. Choose **Set up manually** if that menu appears.
3. Enter a name and instructions.
4. Expand **Advanced settings** and, on the **General** tab, turn on **Only on this computer**.
5. Select a **Local folder**.
6. Pick a schedule preset in the **Trigger** card.
7. Choose a permission mode and model.
8. Click **Create**.

**Create** stays unavailable until you pick a local folder, and Desktop asks you to trust that folder if you haven't yet.